**Organization-wide controls in Claude Code settings**

Claude Code reads settings from user, project, local and managed files. Managed settings are the ones an organization deploys, and some keys are accepted only there.

Model choice is the first area. The `availableModels` key restricts which models users can pick and may appear in any settings file, but the two keys that tighten it are managed-only. With `availableModelsMatch`, every model ID entry in `availableModels` permits only the version it names. With `deniedModels`, an administrator blocks specific models, and the block holds even for a model that `availableModels` permits.

Instructions come next. The managed-only `claudeMd` key injects CLAUDE.md instructions across the whole organization. Its neighbor `claudeMdExcludes` has a wider scope: any settings file can use it to skip specific CLAUDE.md files when memory loads.

Plugins and channels have three managed-only keys in this group. `blockedMarketplaces` blocks plugin marketplace sources for the organization, `disableCommandPluginSources` blocks plugins whose installation runs a command declared by the marketplace, and `channelsEnabled` allows channels for the organization.

A key that sounds organizational is not always confined to managed settings. `companyAnnouncements`, which displays the organization's announcements at startup, works in any of the four files. So does `awaySummaryEnabled`, the key for turning off the session recap that appears when someone returns to the terminal. The accessibility key `axScreenReader`, which renders screen-reader friendly output, falls between the two cases: it belongs in user settings (`~/.claude/settings.json`) or managed settings, and not in a project or local file.